Which failures should page the on-call engineer? A team running a fishing-license renewal agent on `claude-opus-5-5` wants alerts only when the agent actually halts. The browser toolset class in the Python and TypeScript SDKs (beta) sorts errors raised by a member, meaning a browser action in the driver, or by the SDK into three cases.

| Error | What Claude gets | Run |
| --- | --- | --- |
| `ToolError` | An error result holding its message | Goes on |
| `ToolsetUsageError` | Nothing | Stops |
| Any other exception | An error result reading `ClassName: message` (TypeScript: `Error: message`) | Goes on |

So the alert belongs on `ToolsetUsageError`. A timeout exception from the automation library inside a click doesn't end the run, because Claude receives it as an error result. One exception to watch: anything raised in the driver's state report method, `_browser_state` (TypeScript: `browserState`), makes the SDK raise `ToolsetUsageError`.